The developer of a cricket-statistics site assumed that any action the server was unsure about would turn up in the approval inbox. One match day the inbox stayed empty while the agent's data-import commands failed.

Under the `auto` permission policy in Claude Managed Agents, the server evaluates each tool call. When it reaches no determination, a pause for approval is one possible result, but not the only one. The server can deny the call without holding it, for example when the organization is out of credits or at a spend limit. The tool-use event then has a top-level `evaluated_permission` of `"deny"` and this `evaluation`:

```json
{
  "type": "auto",
  "evaluated_permission": { "type": "deny", "reason_code": "indeterminate" }
}
```

A `user.tool_confirmation` cannot rescue that call: it is rejected with a 400 unless `evaluated_permission` is `"ask"`. The organization's credits and spend limit are worth checking first.